**Decision guide: checking on a run of the re:Invent 2025 coding agent**

This guide covers `riv2025-long-horizon-coding-agent-demo`, Anthropic's archived demo in which an agent in an AWS Bedrock AgentCore container builds apps from GitHub issues. As of 2026-02-26 its `CLAUDE.md` listed the model `us.anthropic.claude-opus-4-6-v1`, the region `us-east-1` and the execution role `claude-code-agentcore-role`. Harness code lived on `kb/improved-harness`, and the generated app went to `agent-runtime`.

**To see whether the workflow ran,** list its recent runs and read the issue's comments.

```bash
gh run list --repo KBB99/riv2025-long-horizon-coding-agent-demo --workflow "Agent Builder" --limit 3
gh api repos/KBB99/riv2025-long-horizon-coding-agent-demo/issues/ISSUE_NUM/comments --jq '.[].body[:200]'
```

**To see what the agent is doing,** run `aws logs filter-log-events` against the CloudWatch log group `/aws/bedrock-agentcore/runtimes/<runtime ID>`. The agent's subprocess output reaches CloudWatch via OTEL (OpenTelemetry), in events that contain `agent.entrypoint`.

**To see whether code has landed,** query commits on the output branch with `gh api`, using the path `repos/KBB99/riv2025-long-horizon-coding-agent-demo/commits?sha=agent-runtime&per_page=5`.

**If the container dies without an error,** one recorded cause is an IAM role mismatch. In issues #20-21, CDK (the AWS infrastructure deployment tool) put policies on `AmazonBedrockAgentCoreSDKRuntime-*` in place of `claude-code-agentcore-role`, and the container silently crashed. The project fixed this by giving the `deploy-infra` target Makefile defaults for `AGENTCORE_ROLE_NAME` and `VPC_ID`.

**If the run should end now,** look up the session ID in the GitHub issue comment and stop the session.

```bash
make stop-session SESSION_ID=<session-id-from-issue-comment>
```